**Denying Bash on Windows can remove PowerShell as well**

On Windows, a denial of Claude Code's Bash tool can switch off the PowerShell tool along with it, and Claude then has neither shell available. A user who intended to block only Bash might not expect that result. Since version 2.1.287, dated October 1, 2026, Claude Code has flagged the case with a startup warning on Windows.